**Q: We've shipped on several LLM providers, and each one handles model naming differently. Before I hardcode `claude-sonnet-5`, where can I learn Anthropic's rules for these strings and for fixing a version?**

Go to the Claude Platform page titled "Model IDs and versioning," which explains how Claude model IDs, aliases, and pinned snapshots work:

https://platform.claude.com/docs/en/about-claude/models/model-ids-and-versions

A model ID is the string that identifies a model on a given platform, and it can vary by platform. Claude Sonnet 5 is `claude-sonnet-5` on the Claude API, Microsoft Foundry, and Claude Platform on AWS. Amazon Bedrock uses `anthropic.claude-sonnet-5`, and Amazon Bedrock (bedrock-runtime) uses `global.anthropic.claude-sonnet-5`. Your question about fixing a version falls under aliases and pinned snapshots, which the "Model IDs and versioning" page covers alongside the IDs themselves.